Mirela, a backend developer, keeps her hands on the home row all day and dislikes reaching for the arrow keys whenever Claude Code pops up a menu of suggestions while she types. Those keys belong to the `Autocomplete` context, the group of keybindings that applies while the autocomplete menu is open. It has four actions: `autocomplete:accept` (Tab by default) takes the suggestion, `autocomplete:dismiss` (Escape) closes the menu, and `autocomplete:previous` (Up) and `autocomplete:next` (Down) move between suggestions.

She runs `/keybindings` to open `~/.claude/keybindings.json` and adds a block:

```json
{
  "bindings": [
    {
      "context": "Autocomplete",
      "bindings": {
        "ctrl+n": "autocomplete:next",
        "ctrl+p": "autocomplete:previous"
      }
    }
  ]
}
```

Claude Code detects the edit and applies it without a restart.